The wrap-up message in the token-budget pattern for threshold compaction (Claude Messages API, beta `compact-2026-01-12`) is a user turn that asks the model to finish. Order matters: after `pause_after_compaction` halts the API on a summary, the client appends the paused response's content as an assistant message, and only then adds the request to finish if estimated usage has reached the budget. In this Python SDK code, the counter, threshold and budget are application variables.

```python
if response.stop_reason == "compaction":
    n_compactions += 1
    messages.append({"role": "assistant", "content": response.content})

    if n_compactions * TRIGGER_THRESHOLD >= TOTAL_TOKEN_BUDGET:
        messages.append(
            {
                "role": "user",
                "content": "Please wrap up your current work and summarize the final state.",
            }
        )
```